Amara looks after the Macs at a small game studio. A programmer there has asked to add a disk cleanup plugin to the machine that runs Claude Code agents, and she wants a list of what comes with it before she agrees.

The plugin is MSApps Mac Agent Hygiene, and its Claude marketplace listing shows three components under "What's included":

- **Mac Agent Hygiene**, which runs on the user's computer.
- **mac-agent-hygiene**, a skill to be used when the user asks for things like "clean up the Mac" or "remove old worktrees".
- **/hygiene-status**, a command that gives a disk hygiene snapshot of the Mac, covering free space, caches, stale worktrees and LaunchAgent state.

Amara can therefore record one component that runs locally, one skill and one command. Their shared purpose is to keep a Mac that runs Claude Code agents from filling its disk.